**Pointing Claude to another file in a skill**

One file can be written two ways in a skill served over MCP. In the `resources` array of the `skills/list` entry, a form template has the address `skill://pdf/templates/form.md`. In the skill's own text, where Claude is told about that template, it is just `templates/form.md`. Plain relative paths of the second kind are the form to use inside `SKILL.md`.